**Decision guide: adding an MCP server to Claude Code**

An MCP (Model Context Protocol) server gives Claude Code extra tools. Two questions shape the `claude mcp add` command that registers one.

*Question 1: Does the tool need something on your machine?*

If it needs a local resource, such as a browser, the filesystem or a database socket, choose a local stdio server. That is a program Claude Code launches as a subprocess on your computer. If the tool is a service hosted at a URL, connect to it with `--transport http` instead.

*Question 2: Who should have it, and where?* The answer is the server's scope, set with `--scope`.

- **Just you, just this project.** Leave the flag out. The default scope is `local`, which keeps the server private and inactive in other projects.
- **Just you, everywhere.** Choose `user`. The server is active in each project you open and remains private to you. With the hosted Claude Code documentation server as the example:

  ```bash
  claude mcp add --scope user --transport http claude-code-docs https://code.claude.com/docs/mcp
  ```

- **The whole team.** Choose `project`:

  ```bash
  claude mcp add --scope project --transport http claude-code-docs https://code.claude.com/docs/mcp
  ```

  This writes the definition to `.mcp.json` in the project root. Sharing takes one more step, which is committing that file to version control. A teammate who clones the repository and starts Claude Code is prompted to approve the server, and it connects for them after that.

A developer who wants documentation search in every repository would pick `user`. A lead who wants each contributor to one repository to have the same server would pick `project`.